**Two kinds of content in a streamed Claude response with tools**

Ordinary generated text and tool arguments reach the application through different events when a Claude API response is streamed. Code that already prints text as it arrives is reading `ContentBlockDelta` events, and those remain the carrier for regular text. The JSON arguments that Claude writes for a tool call come through another type, so a developer who adds tools to a streaming application must also process `InputJsonEvent`.